**Turning retries off, or allowing more for one call, in Python**

Some applications want a failed Claude API call to get no automatic second attempt, and others want a particular call to get more than the default two retries. The Anthropic Python SDK covers both with one option, `max_retries`. Below, the first client never retries. The second keeps the default and raises the count to five for a single request through `with_options()`.

```python
from anthropic import Anthropic

no_retry_client = Anthropic(max_retries=0)

client = Anthropic()
message = client.with_options(max_retries=5).messages.create(
    max_tokens=1024,
    messages=[{"role": "user", "content": "Summarize HTTP retries."}],
    model="claude-opus-5-6",
)
```